Two colleagues pair on a bug, and one of them is following a Claude Code session through Remote Control that has a share link. He types `/resume` to go back to an older conversation and notices that the remote connection has dropped.

That is intended. Claude Code 2.1.325 changed Remote Control so that `/resume` and `/teleport` disconnect first when the connected session has a share link. They also disconnect when Claude Code can't check whether a share link exists. Getting the connection back takes one command after the switch:

```
/remote-control
```

Running it connects the session to Remote Control again.